**I removed the tools from the agent, so its sessions are fixed too, right?**

*Risk detection flagged an agent in our self-hosted Claude Managed Agents deployment. I turned off the extra tools on the agent. My understanding is that sessions pick up the new config automatically.*

They don't. A session that already exists keeps the tools it started with, no matter what you changed on the agent afterward. The tools you turned off are still present in those sessions until you deal with them.

Start by interrupting any sessions that are running. Then go through each of the agent's sessions and do one of two things: update its tools, or archive it. Think before archiving, because an archive can't be undone and an archived session can lose its files.